**Why a skill draft reads as generic advice**

Lines like "follow best practices for authentication" and "handle errors appropriately" tell an agent nothing about a project's own conventions, its edge cases or the API patterns it relies on. When a draft is full of them, the likely cause is a well-known mistake in creating Agent Skills: the author had an LLM generate the skill from general training knowledge alone and supplied no context about the domain.